**Yesterday I ran `claude mcp add` and it worked. Today, in another repo, `/mcp` says "No MCP servers". I thought adding a server made it global?**

It doesn't by default. Claude Code registers an MCP (Model Context Protocol) server at local scope unless you say otherwise, and a local-scoped server is tied to the project where you added it: the repository root, or the exact directory if you weren't in a git repository. Adding from a different project is one of the most common causes of `No MCP servers`.

Either re-add the server from the project you're in now, or add it with `--scope user` so it isn't tied to a project:

```bash
claude mcp add --scope user --transport http claude-code-docs https://code.claude.com/docs/mcp
```